**Which SDK build was the Zoom plugin's macOS Meeting SDK guide checked against?**

The package was `zoom-sdk-macos-6.7.6.75900`. The Meeting SDK macOS Guide, found in the partner-built Zoom plugin in Anthropic's knowledge-work-plugins GitHub repository, names it in its validation snapshot as the local package that was checked. According to the guide, that package came with `ZoomSDKSample` and native macOS app sources. If your project uses a different build of the Zoom Meeting SDK for macOS, keep in mind that this is the only local package the guide reports checking.